An engineer preparing a talk on slow alerts was browsing Anthropic's On-Call Kit (GitHub repository anthropics/oncall-kit), which puts Claude in a team's incident channel. She found a chat log about a bad release and wondered whether she could cite it as a real outage.

She cannot. The file, `test-fixtures/corpus/threads/INC-2030.md`, is headed "FICTIONAL — test fixture", so the incident is made up.

In the invented thread, dated 2026-05-17, the alert `deploy-error-rate` fires at 16:52. Priya Shah traces the error spike to release r-4412, which went out at 16:10, and notes that the 5xx climb was visible from 16:12. Mel Ortiz calls the threshold "way too slack". Priya rolls back first and says the alert's evaluation window "should be 5m not 30m". Once the baseline is restored, she flags the alert for review because it "fired 40m late".

The engineer can still show the thread if she presents it as fiction.